`RTMS_ZCC_VOICE_EVENT_TYPE` is the Zoom RTMS enum for Zoom Contact Center voice events, separate from `RTMS_EVENT_TYPE`. Its call events are 8 `CONSUMER_ANSWERED`, 9 `CONSUMER_END`, 10 `USER_ANSWERED`, 11 `USER_END`, 12 `USER_HOLD` and 13 `USER_UNHOLD`. Values 10 and 11 apply to a user or agent. The enum continues with 14 `MONITOR_STARTED`, 15 `MONITOR_TRANSITIONED`, 16 `MONITOR_ENDED` and 17 `TAKEOVER_STARTED`. The partner-built Zoom plugin for Claude lists these in its RTMS data-types reference.